**Qualified answers during eval input review**

A qualified answer is a reply such as "mostly, but..." from the owner of a Claude-powered app who has been shown the eval's proposed inputs. In the `/claude-api build-eval` workflow it counts as a change request and does not count as approval. Whoever is building the eval deals with the part after the "but", then puts the revised set in front of the owner once more. Work on the eval continues only when the owner, having seen the updated cases, answers yes.